**The leave-it-alone case for a first running result**

The block that first answers a slow call with `status: "running"` isn't a place for output. With async tools on the Claude Messages API, that settles what happens when Claude's response is left out of `messages`, the last `user` message holds this first running result, and more output arrives from work that is still going. The block stays unchanged. The application either keeps waiting and includes the output in the call's final result, or sends the request again and delivers the output as a late result after Claude's response.